A Claude Code watch, the ongoing pull request work started by `/ship` or `/steward`, can touch your uncommitted work: Claude can edit a file that you're in the middle of changing, and can commit it. When Claude acts without a message from you, Claude Code refuses these commands from Claude:

* `git stash`
* `git reset`
* `git checkout`
* `git add -A`
* `git commit -a`